An independent trader has no particular coin in mind. She wants a shortlist to research: perhaps young tokens in one sector, perhaps derivatives markets on Hyperliquid where positioning is building. Checking candidates one at a time would take her all day.

Screening is one of the jobs of the Nansen plugin for Claude. It can discover tokens using five kinds of filters: market, flow, sector, age and trader. For Hyperliquid perps, meaning perpetual contracts, it screens by a different set of three measures: open interest, funding and netflow. She signs in with her Nansen account and asks Claude, for example, for recently created tokens in her chosen sector, or for Hyperliquid perps by funding. The plugin's tool list includes `token_discovery_screener`, one of 13 data tools that are read-only and use Nansen API credits.